Approval for an Anthropic program belongs to the end customer's organization, and a platform on Claude Platform cannot obtain it for them by sending an enrollment link. What lets an approval reach the platform's traffic is linking the user profile in the Verification Portal, which joins the profile to that organization and approves nothing by itself. From then on, the programs the organization is approved for cover requests sent with that user profile ID. Access levels of the Cyber Verification Program are excluded from this automatic effect and have to be switched on by the customer.